A tunnel client in a Claude Enterprise MCP tunnel stack picks up its connect token at one moment, when it starts. The replacement procedures work with that timing. On Helm, you apply a change that rolls out new pods, and on Docker Compose, you start a second tunnel client that reads the newly stored token. The client also disconnects soon after its token expires, so record the expiry date of every new token that you receive from an Owner.